**Got a tenant ID and client ID from our Entra admin. Where do they go in Claude for Government?**

They go on the Config page of the Claude for Government web portal. To set up the Microsoft 365 connector:

1. Open Config and find Integrations.
2. Expand Microsoft 365.
3. Paste the tenant ID and the client ID.
4. Leave Azure cloud on Commercial, unless your Microsoft tenant is in GCC High or DoD.
5. Check that Access matches the permissions your Entra administrator approved in Microsoft Entra.
6. Save.

The Azure cloud choice depends on where your Microsoft tenant lives, so change it from Commercial only for GCC High or DoD tenants.